# Pull request review: bearer tokens in the C# and Go Bedrock clients

**Author's summary.** Our order service (C#) and our indexer (Go) call Claude Opus 4.6 on Amazon Bedrock's `bedrock-runtime` endpoint. This change authenticates both with a bearer token, so the application teams no longer look after AWS credentials, IAM roles or account-level permissions.

```csharp
using Anthropic.Bedrock;

var client = new AnthropicBedrockClient(
    new AnthropicBedrockApiTokenCredentials
    {
        BearerToken = "your-bearer-token",
        Region = "us-west-2",
    }
);
```

```go
import (
	"github.com/anthropics/anthropic-sdk-go"
	"github.com/anthropics/anthropic-sdk-go/bedrock"
	"github.com/aws/aws-sdk-go-v2/aws"
)
// ...
	cfg := aws.Config{
		Region:                  "us-west-2",
		BearerAuthTokenProvider: bedrock.NewStaticBearerTokenProvider("your-bearer-token"),
	}
	client := anthropic.NewClient(
		bedrock.WithConfig(cfg),
	)
```

**Comment 1, motivation.** Agreed. Bedrock supports bearer tokens as a substitute for AWS credentials, and a corporate setup like ours is where they help.

**Comment 2, C#.** The shape is right. `AnthropicBedrockApiTokenCredentials` holds the token and the region together, and it is the argument to the `AnthropicBedrockClient` constructor.

**Comment 3, Go.** Also correct. The token isn't an option on the client itself here: it is wrapped by `bedrock.NewStaticBearerTokenProvider`, assigned to `BearerAuthTokenProvider` on an `aws.Config`, and delivered through `bedrock.WithConfig`. That is why the AWS `aws` package appears in the imports.

**Comment 4, the token's location.** Passing it in code is one of two supported routes. The other is exporting `AWS_BEARER_TOKEN_BEDROCK`, which the Anthropic SDK picks up when it resolves credentials from the environment. Consider that route, since deployment already sets variables for both services.

**Comment 5, blocking.** Neither project pins its SDK. Both call `us.anthropic.claude-opus-4-6-v1`, and models numbered 4.6 or lower don't support API version `2026-10-21` on Bedrock, which the latest SDK sends by default. An upgrade could produce 400 errors, so pin the versions in use today.